**`index.html` for parallel hill-climb flows**

`index.html` is the links page that the claude-api skill's full report viewer can write when `/claude-api hillclimb`, the loop that improves a Claude-powered app against a fixed eval, has several flows running in parallel. Each flow has its own directory under `.claude/hillclimb/`, and the page links to every child flow's report. The command below, run with `node` or `bun`, creates it:

```
build-report.mjs --index .claude/hillclimb/
```

Indexing belongs to the full viewer alone. The fallback builder, `build-report-lite.mjs`, does not offer it.